A `gcloud` application-default access token authenticates the skill upload shown here, and both the project and the workspace ID are part of the URL path. The file is posted as multipart form-data in `files[]`, with `anthropic-version` set to `2026-10-21`.

```bash
curl https://claude.googleapis.com/v1/projects/$ANTHROPIC_GOOGLE_CLOUD_PROJECT/locations/global/workspaces/$ANTHROPIC_GOOGLE_CLOUD_WORKSPACE_ID/invoke/v1/skills/$SKILL_ID/versions \
    -H 'Content-Type: multipart/form-data' \
    -H 'anthropic-version: 2026-10-21' \
    -H "Authorization: Bearer $(gcloud auth application-default print-access-token)" \
    -F 'files[]=@/path/to/file'
```

This is the Google Cloud (Anthropic managed) form of the Claude API's beta Create Skill Version method.